An adjunct launching a small civil rights clinic has no student handbook yet and hasn't tracked down the county court's local rules. She wants to know what she loses by setting up anyway. In Anthropic's claude-for-legal legal-clinic plugin, each missing document has a defined effect. Without a handbook, `/ramp`, the student onboarding command, covers the plugin's commands but not her clinic's own procedures. Without local court rules, `/draft`, which produces first drafts, formats documents using state defaults. The plugin's cold-start-interview skill tells Claude to name these gaps once setup is done, saying that `/ramp` will be thin until a handbook is uploaded and that local rules should be uploaded when she has them.